The tech lead of a four-person team wants Claude to look over each proposed change when it is first submitted and again when it is updated. The README of the Claude Code Base Action (`anthropics/claude-code-base-action`) has a PR code review example that begins this way:

```yaml
on:
  pull_request:
    types: [opened, synchronize]

jobs:
  code-review:
    runs-on: ubuntu-latest
    steps:
      - name: Checkout code
        uses: actions/checkout@v6
        with:
          fetch-depth: 0

      - name: Run Code Review with Claude
        id: code-review
        uses: anthropics/claude-code-base-action@beta
```

The workflow triggers on `pull_request` events of types `opened` and `synchronize`, runs on `ubuntu-latest`, and checks out with `fetch-depth: 0`. The step with `id: code-review` has a prompt that asks for a markdown review focused on code quality, potential bugs and performance issues.

This action enforces no trust boundaries. For untrusted input such as fork pull requests, the README directs users to `anthropics/claude-code-action` instead.